**Q: Did Claude write Anthropic's education report on how people check Claude's work?**

No. The Anthropic Education Report "How people check Claude's work", dated 2026-09-10, was fully written by a human and then revised with the help of AI. Kristen Swanson designed the research, led the analysis and wrote the report, with feedback from Matt Gallivan, Jeff Olson and Erik Olesund. AI had other roles in the study, which may be where the confusion comes from. Anthropic Interviewer, which is powered by Claude, conducted the interviews with Claude Academy participants, and an LLM performed the thematic coding of the transcripts, subject to human review.